**What Determines a Claude Code Bill on Google Cloud**

Claude on Google Cloud is priced by consumption, so an organization's bill reflects how much its developers use Claude in its Google Cloud environment. For Claude Code, Anthropic's agentic coding tool, the bill is the product of two things: how many tokens the tasks consume and which models handle those tasks.

The token count grows with the complexity of a task and the length of a conversation. It also depends on the kind of tool in use. Anthropic describes chat as a Q&A conversation, while an agentic tool such as Claude Code spends more tokens per task because the work has many steps: it reads files, runs tools and reasons across a whole task. The second factor is model choice. Every model has its own price per token, which makes matching the model to the task a major way to control cost.

Anthropic set out this account in "Manage costs and demonstrate ROI for Claude Code on Google Cloud", an article published on October 27, 2026 and inspired by a webinar with Google Cloud. The article organized spend governance around three independent levers. Control means guardrails that guide usage without over-restricting access or unintentionally blocking people. Track means granular oversight of where spend is happening, and where it will continue to go, before the bill arrives. Prove means identifying the value that the organization gets from its token spend and attributing where that value comes from.

Price per token, in the article's view, does not give the full picture. Anthropic named cost per task as the most important metric and said it can be monitored and analyzed by tracking usage.